**Q: Before I let my team use the ai-governance-legal policy-monitor skill, I want to confirm something: it never edits our AI policy or our use case registry on its own, correct?**

Correct. The policy-monitor skill in the AI Governance plugin (anthropics/claude-for-legal) does not update the AI policy itself. It drafts suggested language and flags decisions, and a human reviews and approves every change.

The same applies to the use case registry, the team's record of AI use cases and their status. The skill does not update it automatically; it flags registry gaps and drafts entries for human review before they are added. This matches the plugin's general position that every output is a draft for attorney review and not a legal conclusion.